**Q: I keep seeing "Black Diamond" in the Claude marketplace. What does it actually do?**

Black Diamond is a plugin listed in the Claude marketplace that supplies client, portfolio, and performance data for advisors. According to its listing, the plugin connects Claude to Black Diamond so that you get answers from your own data in plain language. The listing's stated benefit is that you don't have to switch screens or run manual lookups to reach those answers. You put the question to Claude in ordinary words, and the answer draws on the data held in Black Diamond. Its one-line description in the marketplace reads "Client, portfolio, and performance data for advisors."